Editors using a magazine's fact-checking assistant want answers that point back to the report they came from. The developer has also been typing each report's name and background into the prompt by hand. The `document` content block of the Claude Messages API has fields for all of this. It references a PDF or text file uploaded through the Files API, using a `source` object that carries the `file_id`:

```json
{
  "type": "document",
  "source": {
    "type": "file",
    "file_id": "file_011CNha8iCJcU1wXNR6q4V8w"
  },
  "title": "Document Title",
  "context": "Context about the document",
  "citations": { "enabled": true }
}
```

Three fields sit beside `source`, and each is optional. `title` holds the report's name, `context` holds context about the document, and `"citations": {"enabled": true}` turns citations on. A block with only `type` and `source` is also valid.